**Choosing how to end a customer connection**

To cut every connection an app has on one customer's user profile, send the `uprof_` ID as `user_profile_id`. For a single connection, send its `ocon_` ID as `connection_id`. On a `billing:attribution` connection, an access or refresh token sent as `token` takes down the connection and all its tokens. Only one of the three may appear, alongside client authentication, and adding `token_type_hint` changes nothing. The request goes to the Claude Platform OAuth (beta) revocation endpoint, `https://auth.claude.com/v1/oauth/revoke`, with body parameters such as:

```
user_profile_id=<uprof_ ID>
client_id=<client ID>
client_assertion_type=urn:ietf:params:oauth:client-assertion-type:jwt-bearer
client_assertion=<JWT>
```